Per-user daily activity in the Claude Enterprise Analytics API is not limited to Claude Code. For chat, it covers conversations, messages, projects, files, and artifacts. For Chat and Cowork unified, which brings Cowork's features into claude.ai chat, it covers chat activity and Cowork sessions. Other Claude products used in the Claude Enterprise organization are included in the user activity data too.